**Text and citation settings of a search result in Managed Agents**

The text inside a search result in the beta Claude Managed Agents API cannot be empty, since the `text` string has `minLength: 1`. That string is paired with `type: "text"` in the object `BetaManagedAgentsSearchResultContent`. Whether citations are turned on for a given search result is a separate true-or-false setting, expressed by the boolean `enabled` in the object `BetaManagedAgentsSearchResultCitations`.